**Support playbook: replying to users who signed up with Claude**

These reply notes are for a product that offers sign-up from its Claude connector. That feature relies on signing in with Claude, a beta service whose behavior can change. "Claude's request" means the authorization request that Claude sends to your server when a person connects the connector; your server saves it along with the current time.

**"I left sign-up open over lunch, and now the page says to start over."**
The page is right. Once more than 30 minutes separate the saving of Claude's request from the final redirect, Claude refuses that redirect, so the server doesn't attempt it. Tell the person to go back to Claude and connect again.

**"I picked Continue with Claude, but you asked me to log in."**
The email address from their Claude sign-in matched an account that already exists with you, and that account requires a login before linking. The server holds on to Claude's request while it waits. Logging in to the matching account links it and leads to the permission screen, the page where the person allows Claude access.

**"I logged in to my other account, and nothing was linked."**
That is intended. In this situation, only a login to the account whose address matched creates a link.

**"I signed in on your site with Claude, but your connector isn't in Claude."**
Signing in to your product and adding the connector are separate actions, and the first doesn't perform the second. Point the person to the **Connect to Claude** button on the page shown after sign-in. It links to the listing URL, with your listing's slug in place of `SLUG`:

```text
https://claude.ai/directory/connectors/SLUG
```